**Q: How does the anthropics/healthcare fraud-detection skill track where each state's Medicaid policy documents live?**

It keeps one JSON config per state, at `state-policy/<st>.json`. State Medicaid policy text is used when adjudicating detectors D4, D19, D20 and D23, and it comes from 51 state sites built on about 7 distinct architectures. Every config holds four things: the state's `index` URL, a `docs[]` list, `fetchVia` and `siteArchitecture`. The full per-state table is in `STATES.md`.

The skill's REFERENCE-DATA.md warns that these configs go stale. Sites get restructured, document IDs rotate, and monthly releases bump the path, so a URL in a config can stop working and the config then needs updating.